**I'm writing an allowlist of content block types for my Python history store. For Claude's reasoning, is one type enough?**

You need two. Besides `thinking`, the Claude API can return a `redacted_thinking` block when part of the reasoning is redacted for safety. That block carries encrypted data and has no text, and it goes back to the API just like an ordinary thinking block.

```python
REASONING_TYPES = {"thinking", "redacted_thinking"}
```

An allowlist containing only `"thinking"` discards the redacted blocks, and nothing warns you at the moment it happens. The result is a broken turn. The sturdier design skips filtering altogether and stores the response's `content` unchanged, ready to be added to `messages` as one assistant message.